Growers ask an irrigation assistant whether to water today. Its Claude API agent queries a weather service, soil sensors and a reservoir gauge one after another, and most of the wait falls between model calls, while those tools respond.

Slow tools call for four levers in the agent loop. Independent read-only calls can run concurrently, and the three lookups qualify. Each call can start as soon as it finishes streaming from the model. Repeated calls, such as the same forecast for neighboring fields, can be cached. Timeouts can be added for a sensor that doesn't answer.

Tools with side effects or a required order need caution or should be skipped. Opening a valve changes something, and it has to follow the pressure check, so it stays in sequence. Near-instant tools, like the assistant's unit converter, are also skipped.